**Where to look when the connection keeps breaking**

Gareth runs the IT help desk. An engineer whose Claude Code talks to the Anthropic API through the company proxy keeps losing the connection in the middle of tasks, and Gareth has no idea which piece of the network to check.

The message involved is the "Connection dropped" API error. Claude Code 2.1.311 (October 26, 2026) improved it to say where to look first. It points to the proxy or gateway in use, and otherwise to the VPN or firewall. For this engineer the error points at the proxy, so Gareth begins there. The improvement applied to the Anthropic API only. Bedrock, Vertex and Foundry were unchanged, so a colleague who reaches Claude through Vertex does not get the added guidance.